**One thinking setting for every model?**

*We route requests across several Claude models. Can I hard-code a single `display` value in the thinking configuration and expect identical behavior everywhere?*

Don't assume that. The available values and the defaults depend on the model, so look them up for each one you route to. The `display` field controls what streams while Claude thinks, and it offers three kinds of output:

- **Nothing readable**, which can start the final text sooner, although the thinking still runs in full.
- **A readable summary**, suited to a chat UI. On some models it arrives only when thinking ends.
- **Short progress notes** between tool calls, suited to an agent UI. Only some models write them.

Time each model separately and run your eval on the change.